**`ant auth status` and shadowed credentials**

The command `ant auth status` shows which credential source won when more than one is present:

```bash
ant auth status
```

The setup file skill.md of the knowledge-wiki quickstart (anthropics/claude-quickstarts) points to it alongside a warning not to set `ANTHROPIC_API_KEY` together with an ant profile, the stored login created by `ant auth login`. A stale exported key silently shadows the profile. A key set next to `ANTHROPIC_AUTH_TOKEN` wins as well, though in that case the SDK logs a warning and then uses the key.